A platform engineer maintains an internal toolchain that builds every vendor client from a machine-readable API description. She knows Zoom's file is deprecated but needs it anyway, once for TypeScript and once for Python.

The partner-built Zoom plugin's OpenAPI reference (anthropics/knowledge-work-plugins) gives steps for those who still need the spec, for example for custom tooling. She downloads the v2 spec with curl, installs OpenAPI Generator globally, and runs it once per language:

```bash
curl -o zoom-api-v2.json \
  https://raw.githubusercontent.com/zoom/api/442998230a148f403c3d1de1fe7aa54937354fa9/openapi.v2.json

npm install @openapitools/openapi-generator-cli -g

openapi-generator-cli generate \
  -i zoom-api-v2.json \
  -g typescript-fetch \
  -o ./zoom-client

openapi-generator-cli generate \
  -i zoom-api-v2.json \
  -g python \
  -o ./zoom-client-python
```

The `typescript-fetch` run writes to `./zoom-client`, and the `python` run writes to `./zoom-client-python`. The spec covers only about 103 endpoints, and the reference warns of known issues that may cause errors during generation.